# Design note: the authority of a message between Claude Code sessions

In Claude Code cross-session messaging, one session's Claude writes text to another session's Claude. The receiving side treats that text as coming from a peer session, and several rules limit what it can do.

**Origin is labeled.** Claude Code tells the receiving Claude that another session sent the message and that you did not.

**Consent stays with you.** A message never counts as your approval. If a permission prompt is pending, no message from another session can answer it for you.

**Commands are inert.** Text such as `/compact` inside a message arrives as plain text, and Claude Code never executes it.

**Local permissions govern.** When Claude acts on what it read, its tool calls are checked against the permission mode and rules of the receiving session.

## Whether the message is delivered

The `crossSessionInbound` setting can accept, hold or refuse incoming messages. When no value applies, Claude Code decides message by message from both sessions' permission modes, with exceptions such as messages refused in some Agent SDK apps. It sorts sessions into two classes: those that bypass permission prompts, and all the rest, which prompt. The auto, `acceptEdits` and `dontAsk` modes belong to the prompting class. Plan mode counts as bypassing in an interactive terminal session where bypass permissions are available.

| Receiver | Default result |
| :- | :- |
| Prompts for permissions | Delivers each message, holding one for your approval only if the sender identifies itself as bypassing |
| Bypasses permission prompts | Holds each message for your approval, delivering one if the sender identifies itself as also bypassing |